A developer at a staffing agency built a small dashboard that shows, row by row, the notices Anthropic has sent to her organization. Her manager now wants to click a row and have that single notice fetched on its own, without reloading the whole list.

Get Review Notice, an endpoint in the beta Compliance API on the Claude platform, fits the click handler. It reads one review notice:

```
GET /v1/compliance/review/notices/{notice_id}
```

She puts the ID of the chosen notice in place of `{notice_id}`. The dashboard then uses two endpoints from the Review group: List Review Notices, at `GET /v1/compliance/review/notices`, fills the table with Anthropic's notices to the organizations that the API key can reach, and Get Review Notice supplies the single notice when a row is opened. Review cases have their own separate read endpoint under `/v1/compliance/review/cases`.